**Comparison: Jared Sires's work at Anthropic before and after he built with Claude**

Anthropic's series "How Anthropic uses Claude" includes a June 5, 2026 article, "How one Anthropic seller rebuilt his team's workflows with Claude Code." Its subject, Jared Sires, moved from selling to building tools for Anthropic's sellers.

| | Before | As of the June 2026 article |
|---|---|---|
| Role | Account executive | Go-to-market (GTM) product manager, also described as a GTM Architect |
| Daily work | 10 to 15 customer calls, then email late into the evening | Finding problems in how sales operates and building Claude-powered fixes |
| Technical discussions | By his account, he "never had the technical chops to be in these conversations" | He sat in design conversations with product engineers and helped shape new sales tools |

Sires linked the change to a technical barrier that he felt was dissolving. In his words, he was "almost able to design more products and have senior engineers help me implement to the final stretch." He added, "I'm able to augment and do more things."

He had not expected this. Had someone told him a year earlier that he would be a go-to-market product manager at Anthropic, he said, he "would be pretty surprised." He also said that what he designed and built with Claude improved the day-to-day workflows of his broader team along with his own, and that he had space to work more creatively and strategically.

For sellers curious about building similar tools, Sires recommended a small start: open Claude Code, pick a single task that is slowing them down, and ask Claude how to build a solution for it.